When a request that worked on an older model gets a 400 error from Claude Sonnet 5.6, the starting model narrows the search. Messages API code from Claude Sonnet 4.6 may still set a budget for thinking or include `temperature`, `top_p` or `top_k`. Code from Claude Sonnet 4.5, Claude Sonnet 4 or Claude Haiku 4.5 may do the same, and may also finish `messages` with an assistant turn already begun. Claude Sonnet 5.6 rejects all three: thinking budgets, sampling parameters and prefill.